Dmitri runs infrastructure for a company whose Model Context Protocol (MCP) server sits behind a load balancer. To keep each client on the machine that remembers it, he set up sticky sessions, and load across his instances is uneven.

SEP-2575, "Make MCP Stateless," created on 2025-06-18 and now Final, addresses the cause. It makes MCP stateless-first by removing the initialization handshake, the opening exchange that created per-client state, and unbundling its functions into discrete, stateless components. Metadata that was once negotiated in the handshake must instead travel with every request. Each request is then self-contained and can be processed independently.

For Dmitri, the practical step is to work with his developers on clients that send this metadata, such as the protocol version, on each call. The SEP records the design as accepted and omits later changes, so the team implements against the current MCP specification.